**I've got a Bundle ID starting with `capp_`. Quickest way in the Python SDK to print where it's attached?**

List the Bundle's targets, its attachments to Slack channels and workspaces:

```python
client = anthropic.Anthropic()

targets = client.beta.organization.claude_tag.bundles.targets.list(
    "capp_011CZkZjLP1cWxj5EtMmdgbq"
)

for target in targets:
    print(f"{target.id}: {target.type}")
```

The list is paginated, but the `for` loop fetches further pages as needed, so every target gets printed. Don't read the output as a full picture, because targets don't show all of Claude's access. They hold only channels and workspaces, and attachments to anything else must be checked in claude.ai. The Claude Tag API is in beta and available to Claude Enterprise organizations only.